**What can the Salesforce in Claude plugin actually do for a rep day to day?**

According to Anthropic's changelog entry of September 15, 2026, the Salesforce in Claude plugin, then in beta, has 37 skills that cover a seller's daily work. Five kinds of work are named: account research, call prep, deal reviews, pipeline dashboards, and CRM updates. CRM updates are changes written to Salesforce, and by default Claude asks the seller to approve each change before it's written. All 37 skills come as part of one plugin, which was built with Salesforce and brings the seller's accounts, opportunities, and pipeline into Claude.